`block_not_removed` is an HTTP 503 error code in Anthropic's beta Connector Request Blocks API. It signals that the connector was enabled and the Connector Request approved, but its Connector Request Block (the record blocking that directory connector for the organization) could not be removed. The caller has two ways to finish: repeat the request, or delete the block. Its `details` field is a `BetaBlockNotRemovedErrorDetails` object with this code:

```
error_code: "block_not_removed"
```